**We mostly do tool calling with Claude. Is structured outputs relevant to that, or how else would you use it?**

It is relevant. Anthropic's November 14, 2025 announcement, which covered Claude Sonnet 4.5 and Opus 4.1, describes two ways to use structured outputs on the Claude Developer Platform: with JSON or with tools. In the JSON approach, the developer puts the schema definition in the API request, and the response matches that schema. In the tools approach, the developer defines the tool specifications, and Claude's output conforms to those tool definitions automatically. A team working with tool calls would use the second approach.